**Triage confirmed several findings. I want to pull the latest changes and then have Claude Security patch them. Does the order matter?**

It does. At the end of a Vulnerability Triage run, the Claude Security plugin in Claude Code offers to turn the report's valid findings into patches, and accepting that offer is how you get them. If you commit, pull, or switch branches before accepting, you have to start a new triage. So either accept the offer before pulling, or pull and then rerun the command:

```text
/claude-security triage results.sarif
```

For patches, nothing but the list should be uncommitted or untracked when the triage starts. Run `git status` once the patch job ends, since an agent can edit your files by mistake.